**We need approvals now. Must we rip out the Go tool runner?**

*Our service already uses the Go SDK's tool runner with Claude. A new tool needs sign-off before it acts, and a teammate says that forces a rewrite into a manual loop.*

No rewrite is required. A manual loop, where your code executes tools and returns results itself, is a good fit when a call needs a person's approval first. Code that already uses the beta tool runner (`BetaToolRunner`) in the Anthropic Go SDK has another option, which is to gate approvals in the tool's handler.

The handler is the function you supply when creating the tool, for example with `toolrunner.NewBetaToolFromJSONSchema`. Put the approval check there, and deny the tool call from inside it when approval isn't given. The runner can keep managing the conversation loop.